Last quarter a mobile developer, Hana, connected Claude Code to Amazon Bedrock. Her platform team has since moved to a different AWS region and issued new credentials, and she is considering a logout and a setup from scratch, since she no longer remembers which models she chose.

Reopening the wizard is enough. Running `/setup-bedrock` in Claude Code at any time after sign-in brings back the Amazon Bedrock wizard, where credentials, region, and model pins can all be changed. A model pin is the choice of a specific Claude model for Claude Code to use.

The wizard asks for the region, verifies which Claude models the account is able to invoke, and offers to pin them. On a repeat run, the model pin step begins from the models that are currently pinned, so Hana sees her earlier choices while she enters the new region and credentials.